**Questions and answers on discussion and annotation in ELA plans**

These answers describe English language arts (ELA) lessons from `k12-lesson-plan-creation`, a skill in Anthropic's `anthropics/k12-teacher-skills` repository.

**How does a grades 3–5 discussion run?**
It uses Think-Write-Pair-Share, in which all students write before speaking. The questions climb in order: general understanding, key details, vocabulary/structure, author's craft. A Vocabulary phase follows with 2 Tier 2 words in text context, which students carry into the writing task.

**What changes in grades 6–8?**
Students first annotate with an assigned lens (claim development, craft moves, or evidence for the central idea) and compare notes with a partner. Think-Write-Pair-Share then opens into whole-class talk that goes from literal comprehension to analysis. Grade 8 or strong groups use a fishbowl or Socratic Seminar, and discussion quality is debriefed along with content.

**What is the teacher's role in grades 9–12?**
The teacher probes rather than directs, because Academic Discussion is student-to-student. A Socratic Seminar cites specific passages by line. Beforehand, students annotate for a specific analytical lens, rereading a short passage for different purposes. Afterward they analyze the effect and intent of one precision craft move and write a sustained response of arguable claim + textual evidence + analysis, adding a counterclaim in argument.

**What does the written plan supply for these phases?**
In the "Lesson sequence" section, each discussion phase has specific text-dependent prompts, not generic ones. Each phase where students read, do word work, write or sort has 3 or more look-fors. A look-for names a specific student behavior, why it matters for the standard, and what to do.